# Admin checklist: skills after applying the HIPAA configuration to Claude Code and Cowork

Use this checklist when the Primary Owner of a Claude organization applies the HIPAA configuration to Claude Code (local mode) and Cowork (local mode). The settings named here are in the "Policy" tab of Organization settings > Plugins & skills.

- [ ] **Expect Skills to turn off.** They remain off until an Owner turns on **Skills**.

- [ ] **Expect User-created skills to turn off.** Members can't create skills until an Owner turns on **User-created skills**, which is a separate switch from Skills.

- [ ] **Don't plan around group sharing.** Members can't share skills with a group under this configuration, and there is no setting to allow it.

- [ ] **Understand where skills reach once enabled.** With Skills on, any skill that a member turns on in Claude is also available in that member's Cowork and Code tab sessions.

- [ ] **Note the BAA limit before enabling.** Skills are available under this configuration, but they are not covered under your organization's BAA.

- [ ] **Compare with the usual defaults.** On Team plans, and on Enterprise plans that haven't set a skills preference, the **Skill sharing** toggle (sharing with specific colleagues) starts on, while **Share with groups** starts off and an admin can enable it. For organizations with HIPAA readiness or other regulated configurations, skills and skill sharing start off instead, and an admin can enable them in the "Policy" tab.

- [ ] **Tell reviewers about duplicate checks.** Reviewers of submissions to the organization library normally see a **Possible duplicate** tag on items resembling existing ones. Those checks don't run for organizations with HIPAA, nor for those with zero data retention, FERPA, or customer-managed keys.